**Check your type annotations after rerouting a Models request**

A helper function declared to handle model records from the Claude SDK may need a new signature during the move to API version `2026-10-21`. If its caller now goes through the beta Models methods in order to send beta headers, the records have a different type than before. Non-beta list and retrieve calls produce `ModelInfo`, and beta ones produce `BetaModelInfo`. Ruby code refers to the first as `Anthropic::ModelInfo` and to the second as `Anthropic::Beta::BetaModelInfo`.